A theater company closes out each production with a checklist, and its developer ticks "Claude cleanup done" as soon as the claude.ai project removal returns 200.

That 200 comes from Delete project in the Compliance API (Claude Enterprise, `delete:compliance_user_data` scope). For a project in the new projects experience, it means the project is gone. It does not prove that all related content is gone.

These can remain:

- Some of the project's remote sessions
- Sessions from before an upgrade from a classic project
- Some scheduled tasks, which their owners can delete in claude.ai
- Files that users uploaded, since the project held its own copies
- Some chats

These do remain:

- Artifacts that the sessions published
- Files that sessions left on users' computers or self-hosted runners

The single tick becomes "project deleted," followed by a follow-up line for each kind of leftover.